**`is waiting. Claude's last turn` and `is still waiting on an error`**

These two messages can appear during a Claude Code watch, Claude's ongoing work on a pull request after `/ship` or `/steward`. When the message says that a sign-in or access failed, look up the error printed above it and fix that before anything else. Sending Claude a message retries right away, but be aware that doing so can lift the watch's limits for that turn.